**I heard the Turquoise plugin for Claude is only a price lookup, where you name a service and get a number back. Is that all it does?**

No, its Claude Marketplace listing describes more than that. The Turquoise plugin, which connects Claude to Turquoise Health's proprietary healthcare pricing data, supports three kinds of work. First, you can search across healthcare entities. Second, you can explore how those entities relate to each other. Third, you can analyze in-network rates across service categories. Rates are therefore one part of the plugin, alongside finding entities and following the relationships between them, and the rate work is described as analysis that spans multiple categories of service.